Every new client asks a self-employed illustrator for the same tax form, and she is tired of retyping her name, business name and address each time.

PDF Tools, a plugin in the Claude marketplace, fills W-9s, 1099s, rental applications, waivers and any fillable PDF. To avoid retyping, it saves personal or business details as reusable profiles, which are stored sets of details that can be applied to later forms. Four tools handle them: `save_profile` saves a set of details, `list_profiles` lists the saved ones, `load_profile` loads one, and `fill_with_profile` applies a profile to a form. The illustrator saves her business details once, then applies that profile to each new W-9. The plugin's listing says that with saved profiles, repeated forms take seconds instead of minutes.